`taskId` and `activeForm` are the canonical key names in the Task tools' inputs, but TypeScript Claude Agent SDK code should not assume they are present in streamed `tool_use` blocks. A `TaskUpdate` block may carry its ID as `id` or `task_id`, and both `TaskCreate` and `TaskUpdate` may carry the active label as `active_form`. The `??` operator tries each spelling in turn.

```typescript
const input = block.input as {
  taskId?: string;
  id?: string;
  task_id?: string;
  activeForm?: string;
  active_form?: string;
};
const taskId = input.taskId ?? input.id ?? input.task_id;
const active = input.activeForm ?? input.active_form;
```